A crowdfunding site's campaign-vetting agent rereads a long conversation on every request, and its developer wants to estimate what prompt caching, which reuses repeated context, would save. The DeepResearch Bench II caching chart in Anthropic's cost-and-intelligence guide for Claude Platform is a useful reference for research agents, once its method is clear.

The chart takes recorded requests and re-prices them with every input token at the uncached rate. The evaluation harness set the cache breakpoints, so his own placement may give a different saving.

Dates matter too. Both the caching chart and the effort chart show October 22, 2026 runs of Claude Fable 5.1, Claude Opus 5.5, and Claude Sonnet 5.5, at the same effort levels as the November 3 measurement. He labels chart values with the October date and keeps them apart from the November scores and costs.